# How to cut self-hosted Claude Managed Agents sandboxes off from the internet on Kubernetes

A self-hosted Claude Managed Agents install on Kubernetes runs each session's shell and file tools in a sandbox pod. The `egress.mode` value in `cma-values.yaml`, the values file of the sandbox Helm chart, decides what those pods can reach. In `closed` mode they reach only your servers and the dispatcher, the component that assigns pods to sessions.

**1. Get the server's IP address.** A `closed` sandbox has no DNS and can't look the server up by name. Once the server is installed, print its address:

```bash
kubectl -n cma-server get svc cma-server -o jsonpath='{.spec.clusterIP}'
```

When the server values file sets `earlierNames: true`, the Service is called `cma-onprem`. Use that name here and in the `name` value below.

**2. Swap out the entire `egress` block.** Put the printed address in place of `10.96.0.20`:

```yaml
egress:
  mode: closed
  closed:
    hosts:
      - name: cma-server.cma-server.svc
        address: 10.96.0.20   # your server's address
  cmaServer:
    pods:
      namespace: cma-server
      matchLabels:
        anthropic.com/role: server
    port: 8400
```

**3. Apply the file.** For a first install, install the sandbox chart in the normal way:

```bash
helm install cma kubernetes/chart --namespace cma -f cma-values.yaml --wait
```

An existing install needs more care, because the change permanently deletes the `/workspace` files of every session, finished sessions included. Wait for running sessions to end and copy out the files you need. Next, remove the sandboxes of earlier sessions, and only then upgrade:

```bash
helm upgrade cma kubernetes/chart --namespace cma -f cma-values.yaml --wait
```